**`repository_renamed` when a new repository reuses the old name**

`repository_renamed` still applies after a name is reused. Take a Claude Tag Bundle that holds `acme/api`, which is renamed `acme/api-v1` before a different repository takes `acme/api`. Sending the write access list `["acme/api"]` to Update Bundle Repositories returns this error, with `acme/api` mapped to `acme/api-v1`. Sending `["acme/api-v1"]` changes nothing, and `["acme/api", "acme/api-v1"]` grants both repositories. Granting only the newcomer takes two requests: both entries first, then `["acme/api"]`. The Claude Tag API is a beta for Claude Enterprise organizations only.